The "agent console" is an internal tool that solar installer Freedom Forever built on top of Claude Agent SDK to manage its agent workflows. According to Anthropic's case study, it now serves as a platform for the entire team. Only a handful of developers work directly in the SDK layer, while many more people use the console's UI to configure skills and workflows.